A report generator that sends its shared prompt to the Claude API once in the morning and once in the evening finds the cached prefix gone each time. The longer 1-hour lifetime cannot span that interval, and the 5-minute one cannot either. For start-to-start gaps above an hour, picking a different TTL (time-to-live) is not the fix. What remains is to accept the cold miss or to re-warm the prompt cache on a schedule, known as pre-warming.